**Q: So violating the GPL v3 ends my rights automatically, but I can get them back by stopping. Have I got that right?**

Yes, with conditions. Section 8 (Termination) of the GNU GPL v3.0, reproduced for FFmpeg 7.0.2 in THIRD_PARTY_NOTICES.md of anthropics/skills, makes void any attempt to propagate or modify a covered work other than as the License expressly provides. The attempt automatically terminates your rights, including patent licenses granted under the third paragraph of section 11. If you cease all violation, your license from a particular copyright holder is reinstated provisionally, unless and until that holder explicitly and finally terminates it. Reinstatement is permanent if the holder fails to notify you of the violation by some reasonable means prior to 60 days after the cessation.